**Which keys turn on Design and Slides**

In a third-party (3P) deployment of Claude Desktop, turning on `artifactsEnabled` is the first requirement for two features that are otherwise off. It has to be paired with `artifactsDesignEnabled`, with `artifactsSlidesEnabled`, or with the two together. These features left beta and became generally available on 2026-12-15, in v19.28495.1, and still remained off until those keys were set. They are Design and Slides.